**Q: I've noticed AI chatbots repeating old details about our business that we changed a while back. Can the SEO Toolkit & AI Visibility - Automations.app plugin help me pin down what's stale?**

Look at its `ai-answer-fact-drift-review` skill. According to the plugin's listing in the Claude marketplace, this skill identifies material outdated statements in observed AI-generated answers about a business. Three inputs are listed for it: actual dated example answers, the current primary facts, and proof of change. In your case that means the AI answers you really saw along with their dates, the facts as they stand today, and evidence that those facts changed. The stated target is outdated statements that are material.